**Our admin controls plugins and the Productivity plugin isn't showing up for me in Claude Cowork. Am I stuck until they approve it?**

You can go ahead without it. The Productivity plugin supplies the `/start` and `/update` skills as a convenient starting point, but if your admin manages plugins and it isn't available yet, simply skip that installation step. The morning briefing prompt works in Claude Cowork without the plugin. It begins like this:

```
Run my morning briefing. Tell me what's on fire, what's due, who's waiting on me, and the three things I should do first. Keep it under a page.
```

The rest of the setup stays the same: add connectors for your tools and point Claude at a Daily working folder.